**Q: What's in the report after a bar-prep-questions session, and what happens if I keep missing the same topic?**

At session end, the bar-prep-questions skill in the law-student plugin of Anthropic's claude-for-legal repository has Claude report your score, the missed questions with what went wrong, the 2-3 weak subtopics where misses clustered, and your strong subtopics. The report also gives the pattern versus prior sessions, when `session_history` has earlier sessions on the subject, and a study plan update with the next scheduled session.

For a subtopic that stays stuck, the report template's example reads: "Hearsay exceptions missed in 3 of last 4 sessions — this is stuck. Route to /law-student:socratic-drill." That command is the plugin's Socratic drilling skill.